**I'd rather see an error than have Claude Code move me to a different model on Bedrock. Is there a switch for that?**

There is, and it takes two steps. First, set this environment variable (Bash or Zsh shown):

```bash
export CLAUDE_CODE_DISABLE_MODEL_ACCESS_FALLBACK=1
```

Second, remove any fallback model chain you configured. Do both to have rejected requests fail instead of switching.

For context, when Amazon Bedrock rejects a session's model as unavailable to your account, Claude Code ordinarily moves the session to another model, or to your configured fallback if you set up a chain, and the automatic switch shows a message starting with `Switched to <fallback> because <model> is not available`.